**We keep our keys in Google Cloud. I heard Claude Platform's bring-your-own-key option only works with AWS. Is that true?**

No, Google Cloud works too. Customer-managed encryption keys (CMEK) on the Claude Platform accept a key that your organization owns in its cloud key management service, or KMS, and Anthropic names two supported services: AWS KMS and Google Cloud KMS. With either one, the key is used to encrypt certain data at rest, meaning data that is stored. Anthropic's wording is "certain data at rest", so the encryption applies to some stored data and is not described as covering all of it.